Getting a customer from an intention to buy to a filled cart can be handled through conversation inside a company's own app. The skills Anthropic offers for this job cover catalog search and discovery, planning and shopping lists, cart actions and checkout, customer care, and personalization and memory. In the Claude commerce agent blueprint, Anthropic's forkable repository for commerce teams, the agent type that carries these five skills is the consumer agent.